The go/no-go reference in the grant-rfp-writer skill of Anthropic's Small Business plugin tells bidders to read the eligibility language of a solicitation literally. Its example is the sentence "Eligible applicants are units of local government," which excludes a nonprofit even when that nonprofit partners with a local government. The reference allows that partnering is sometimes the answer, while warning that it amounts to a different bid with a different lead.